Getting output such as `Workspace ID: wrkspc_01JwQvzr7rXLA5AGx3HKfFUJ` from a Python program means reading a header off a Claude Messages API response. The environment variable `ANTHROPIC_API_KEY` should hold a key scoped to one workspace rather than an Admin API key. Anthropic's Python SDK then exposes the headers through `with_raw_response`:

```python
client = anthropic.Anthropic()

response = client.messages.with_raw_response.create(
    model="claude-opus-5-6",
    max_tokens=1024,
    messages=[{"role": "user", "content": "Name three primary colors."}],
)
workspace_id = response.headers.get("anthropic-workspace-id")
print(f"Workspace ID: {workspace_id}")
```